An internal wiki at a board-game rules explainer documents how to set up Claude Opus 5.6, and a new hire wonders whether those notes apply to every model with a retention rule. They cover only that one model.

On Claude Models on Google Cloud (Google managed), Covered Models require 30-day data retention unless you qualify for zero data retention. Claude Opus 5.6 meets the requirement through data sharing, which gives Anthropic access to its prompts and responses. For any other Covered Model, go to Google Cloud's "Anthropic's Claude on Google Cloud models" documentation, open that model's page, and follow the steps given there to enable it.

Broader questions about what happens to request data also lead to Google. Google Cloud governs data handling for this offering and describes it on the page "Agent Platform and zero data retention."